# Claude Tag settings with and without `include_inherited`

In the beta Claude Tag API, two objects describe the configuration of a Slack channel or workspace. `BetaClaudeTagSettings` holds the settings themselves. `BetaClaudeTagSettingSources` states, for each setting, which settings level its value in `settings` comes from. The meaning of null in both objects depends on `include_inherited`.

| Object | Without `include_inherited` | With `include_inherited` |
|---|---|---|
| `BetaClaudeTagSettings` | A null setting is not set on this settings level and is inherited | The rule differs by field, as listed below |
| `BetaClaudeTagSettingSources`, setting stored by the channel or workspace | The source names the channel or workspace itself | Not null |
| `BetaClaudeTagSettingSources`, setting not stored by the channel or workspace | Null, or an empty list for `instructions` | Not null; the source is `default` if no settings level sets the value |

With `include_inherited`, the fields of `BetaClaudeTagSettings` fall into three groups:

- `enabled` and `guest_policy` are never null.
- `instructions`, `model` and `environment_id` are null when no settings level sets them.
- `reply_mode` is null unless the channel itself stores one.

The two objects therefore treat null differently once `include_inherited=true` is used. No member of the sources object is null, while four fields of the settings object still can be. A `model` that no level sets appears as null in the settings and has the source `default`. Without the option, a null `model` says less: only that this channel or workspace does not set it.